A storage setup that already passed the Claude Console's **Test setup** should sometimes be left exactly as it is, storage destination included. For customer-owned storage on Amazon S3 in Enterprise Frontier Safeguards (beta), running a Terraform apply of the seven-role file inside such a setup's folder would delete its existing roles and cut off Anthropic's access. The setups at risk are those whose IAM roles have fixed names, for example `anthropic-efs-ingest`.